**No field labeled "monthly ceiling"**

A birdwatching app expects a busy migration season and needs both more throughput and a higher monthly ceiling. Scanning the Claude Console's **Request higher limits** form for Claude Models on Google Cloud (Anthropic managed), the developer finds no box for the ceiling.

It goes in **What are you building, and why do you need higher limits?**, which holds:

* The use case and the reason for higher limits
* Different token numbers for any chosen model that needs them
* A request for a higher monthly spend cap, the monthly maximum on the Start, Build, and Scale usage tiers

**Expected monthly spend** takes a whole number of US dollars, such as 6000. Every field must be filled in, but rough estimates are fine for the numbers. Organizations with HIPAA readiness, zero data retention, or customer-managed encryption keys can't use the form and contact their Anthropic account representative or sales.